A 503 response carrying the error code `chat_delete_remote_sessions_unconfirmed` means that an attempt to delete a Claude chat stopped at its first step. Remote sessions belonging to the chat are deleted ahead of the chat, and this code reports that their deletion could not be confirmed, so the chat stays as it was. The error comes from the Claude API's Delete chat endpoint, `DELETE /v1/compliance/apps/chats/{claude_chat_id}`.